The Menti plugin for Claude builds slides from a description: the user says what they want to ask their audience, and Menti creates the interactive slides that fit. According to Mentimeter's listing, an idea for an upcoming meeting can be turned into a Menti, meaning a Mentimeter presentation, "in seconds." The settings it names range from town halls and workshops to lectures and classes.